An upgraded project, meaning a claude.ai project that was moved to the new projects experience, can appear under two IDs in Usage and Cost Analytics API reports by project. Because these reports identify projects by ID, such a project can have two rows. Account for this before charging costs back. Grouping by project is in beta and is offered to Claude Enterprise organizations with access to project tags.